A Developer API key has two possible homes in a direct HTTP request to Claude on the Claude API, while an access token has only one. Both credentials fit in `Authorization: Bearer <token>`. The key alone may also travel in an older header that is never mandatory and serves as a legacy fallback for `Authorization`. That header, which is not a place for access tokens, is `x-api-key`.